One test case haunts the developer of a Claude-powered sheet-music transposition helper: a piece for B-flat clarinet. She wants to follow that case alone from round to round, and she has begun writing a script to merge every result file.

The script is unnecessary in an eval hill-climbing loop, where an app is changed and re-scored on a fixed eval over several rounds. The working directory holds `trajectory/scores.tsv`, which has one column per round. Each value is a case's mean on the primary metric, so the clarinet case's history reads across the rounds in one place. The report builder derives this file, and both the full and the lite versions of the builder do so. For other metrics she would look elsewhere, since this file covers the primary one.